**The `${DIR:?}` guard and Claude Code's critical-path check**

The `${DIR:?}` guard makes the shell stop with an error when `DIR` is unset or empty. It is one way to rewrite an `rm` that Claude Code flags for a glob or trailing slash under a variable; a literal path is the other.

```bash
rm -rf "${DIR:?}"/*
```

Once every expansion is guarded, the removal passes this check, so in `bypassPermissions` mode it runs unprompted unless another critical-path check, which protects directories such as the filesystem root, flags it. The prompt names the flagged `rm` and explains the rewrite. For a normally set variable such as `$HOME`, use a literal path.